**Throwing away a credential that still looks valid**

An on-call engineer at an events company, Sofia, sees Zoom reject a login that her service's cache believes has plenty of time left. Asking the cache again just returns the same rejected value. She needs a way to discard it and get a new one now.

The `TokenBroker` pattern in the Zoom plugin for Claude, a central access token cache described in the guide "Meeting + Webhooks + OAuth Refresh Orchestration", has two methods for this:

```ts
invalidate() {
  this.state.accessToken = '';
  this.state.expiresAt = 0;
}

async forceRefresh(): Promise<string> {
  this.invalidate();
  return this.getToken();
}
```

`invalidate()` clears the cached access token and sets `expiresAt` to 0. `forceRefresh()` calls it and then `getToken()`. Since the cache is now empty, `getToken()` cannot return the old token, so it starts a refresh or joins one in flight. The guide's `createMeeting` example calls `forceRefresh()` after a 401 response.